A developer whose API key belongs to a workspace other than Default needs the workspace ID, as well as the session ID, to open the trace of a Claude Managed Agents (beta) session. The workspace ID fills the path segment after `/workspaces/`. For keys in the Default workspace that segment is the word `default`, which gives `https://platform.claude.com/workspaces/default/agents/sessions/{session_id}`. This Rust line uses `session.id` from the Anthropic Rust SDK and a `workspace` variable holding either value:

```rust
println!("Trace: https://platform.claude.com/workspaces/{}/agents/sessions/{}", workspace, session.id);
```